**One of our members says they tried to delete a Claude.ai chat and it didn't work. Does the Claude Compliance API show anything for that?**

Yes. The Compliance API activity feed, `GET /v1/compliance/activities`, records a failed request to delete a Claude.ai chat conversation as an activity of type `claude_chat_deletion_failed` (the object is named `ClaudeChatDeletionFailed`). Its `claude_chat_id` field identifies the conversation the deletion targeted, with a value like "claude_chat_01HX...", and its `actor` field describes who made the request. A deletion that went through appears under a different type, `claude_chat_deleted`. To list only the failures, filter by type:

```
GET /v1/compliance/activities?activity_types[]=claude_chat_deletion_failed
```

Keep paging until `has_more` is `false`, because a page can hold fewer than `limit` activities while more remain.